# `idp_connection_id` on `sso_login_succeeded` (Claude Compliance API)

`idp_connection_id` is an optional, nullable string on the `sso_login_succeeded` activity, which `GET /v1/compliance/activities` in Anthropic's Compliance API returns when a user successfully signs in with single sign-on (SSO). The field identifies the identity provider connection that the user signed in through.

It does not always hold a value. When the sign-in was not matched to one of the parent organization's identity provider connections, the field is `null` or absent. Activities recorded before the field was introduced omit it altogether.